**Mapping a citation back to your own record**

Labels you attach to retrieved content return with the citation, which lets an application link an answer to its origin. In the Claude Messages API, each `search_result` block needs an identifier and a descriptive heading. The identifier can be any stable string, either a URL or an internal value like `kb://article-1234`. A citation of that block, typed `search_result_location`, takes both labels from the original result. The identifier appears in `source`, whose type is string, and the heading appears in `title`, whose type is string or null.